Three bakeries in a buying cooperative each ask the shared developer to automate who has access to Claude. One has a Claude Console organization, one is on the claude.ai Team plan, and the third has a single individual Claude Console account.

The Admin API, which manages organization resources such as members and invites from code, is available to Claude Console and Claude Enterprise organizations. That settles the first bakery. The Team plan organization cannot use the Admin API, although if that company also has a Claude Console organization, it can use the API with that organization.

The third bakery is blocked for now, because an individual Console account can't create an Admin API key. It must first set up an organization on the Organization settings page of the Claude Console, at `platform.claude.com/settings/organization`.